Between two client calls, a solo practitioner named Helen opens a GitHub repository of legal AI tools that a colleague recommended. The front page is long, and she has only a few minutes to get something working.

The repository is Claude for Legal (anthropics/claude-for-legal), and its README tells newcomers to start with QUICKSTART.md, which it describes as "install in 60 seconds." The README calls itself the full reference, so Helen can leave it for later, when she wants detail on the agents and plugins. If she plans to use the plugins in Claude Cowork, the README lists the steps: install Claude Desktop from https://claude.com/download, get access to Claude Cowork, and then follow the instructions in the video linked under its "Getting started in Cowork" heading.